The `detector` field appears on each document entry, `{title, detector, url, pp}`, in the state-policy configs of the fraud-detection skill in Anthropic's healthcare plugin. Claude tags it with the D-id or D-ids of the detectors that the state Medicaid policy document would inform. The skill's `CRAWL.md` lists these IDs for the tag: D4, D15, D16, D19, D20, D23 and D3.